`stop_reason: requires_action` marks a Claude Managed Agents session that is waiting on the client, and `budget_reached` marks one paused at its budget. These are the two exceptions to normal message queuing, and in both the session accepts only settle events. Under `requires_action`, sending a `user.message` returns a 400 unless the session has async tools. Under `budget_reached`, the way to resume is to change the session's budget or remove it.